Mei is writing a variable validation rule for the storage identifier her Terraform module passes to Anthropic workspaces. Her first draft checks for one prefix, but a team working through Claude Platform on AWS sends her a value that looks like an S3 bucket ARN.

Both forms are valid for `inference_data_privacy.safeguards_storage.external.external_storage_id` in the `anthropic_beta_workspace` resource of the Anthropic Terraform provider. The argument is the External Storage ID, a String that starts with `estrg_`. Through Claude Platform on AWS, storage whose `provider_config.type` is `aws` has its bucket ARN as its ID instead, in the form `arn:<partition>:s3:::<bucket_name>`, where `<partition>` is the partition of the bucket's region. Mei's rule has to accept both patterns.

```terraform
safeguards_storage = {
  external = { external_storage_id = "arn:<partition>:s3:::<bucket_name>" }
}
```